No grace period protects a job that still sends a deleted key to the Claude Compliance API. If an export is midway through a series of calls when its key is removed, the deletion already applies to the following call. This holds for both key types that work with the API, the Console Admin API key and the Compliance Access Key. The opposite case matters too: a forgotten Compliance Access Key has no automatic expiry, so retiring it takes an explicit deletion.